In `latency-optimize`, the claude-api skill's workflow for cutting time per completed task, the layout of result tables depends on what the user cares about. If both the wait and the spend of a Claude application matter, each table carries two columns, one for latency and one for cost. This fits a fixed ground rule of the workflow: seconds, quality and cost are reported together. Tables and detail go in a report file when the work produces one, leaving the chat for short updates.